# Availability card: where Managed Agents skills run

Use this card to check a platform and a model before giving skills to an agent in Claude Managed Agents. A skill is a reusable, filesystem-based resource that supplies domain expertise to the agent.

## Platforms

The feature is in beta everywhere it is offered, under the header `managed-agents-2026-04-01`.

| Platform | Status | Note |
| --- | --- | --- |
| Claude API | beta | |
| Claude Platform on AWS | beta | |
| Claude Models on Google Cloud (Anthropic managed) | beta | |
| Amazon Bedrock | beta | Agents get skills from folders, without the Skills API or a GitHub repository. |

Claude Platform on AWS and Amazon Bedrock are separate rows, and the folder rule is stated for Amazon Bedrock.

## Models

| Family | Supported model IDs |
| --- | --- |
| Fable | `claude-fable-5-2`, `claude-fable-5-1`, `claude-fable-5` |
| Mythos | `claude-mythos-5-2`, `claude-mythos-5-1`, `claude-mythos-5`, `claude-mythos-preview` |
| Opus | `claude-opus-5-6`, `claude-opus-5-5`, `claude-opus-5`, `claude-opus-4-8`, `claude-opus-4-7`, `claude-opus-4-6`, `claude-opus-4-5-20251101` |
| Sonnet | `claude-sonnet-5-6`, `claude-sonnet-5-5`, `claude-sonnet-5`, `claude-sonnet-4-6` |
| Haiku | `claude-haiku-5-5`, `claude-haiku-4-5-20251001` |

Two of these IDs end in a date, `claude-opus-4-5-20251101` and `claude-haiku-4-5-20251001`, and the date is part of the ID.

## Data retention

Zero data retention (ZDR) does not apply to this feature. Sessions are stateful resources, and their transcripts persist until you delete them. Self-hosted Managed Agents under Legacy ZDR is the single exception.